What can go wrong at each step of a procedure, and what to do about it, is information that a runbook should contain, according to Anthropic's Operations plugin. The advice covers both halves: the problem and the response. These are called failure modes in the second tip of the plugin's `/runbook` skill, which creates or updates step-by-step operational runbooks for recurring tasks and procedures.